**Fetching a flagged message through Google Cloud**

An organization that runs Claude on Google Cloud (Anthropic managed) reaches a flagged message by wrapping the Compliance API path in a longer Google one. The prefix identifies the project, the `global` location and `claudeOrganization/invoke`, and the message ID comes last:

```bash
curl https://claude.googleapis.com/v1/projects/$ANTHROPIC_GOOGLE_CLOUD_PROJECT/locations/global/claudeOrganization/invoke/v1/compliance/review/items/$ITEM_ID \
    -H 'anthropic-version: 2026-10-21' \
    -H "Authorization: Bearer $(gcloud auth application-default print-access-token)"
```

This is how the beta Get Review Item endpoint, `GET /v1/compliance/review/items/{item_id}`, is addressed on `claude.googleapis.com`.